**Using the standard client with a Bedrock bearer token**

An astronomy club's newsletter helper, written in Python, already talks to Claude. The treasurer has now handed its maintainer an Amazon Bedrock bearer token and asked that traffic go through AWS, ideally without reworking the code. The standard `Anthropic` client can call Claude in Amazon Bedrock on the `bedrock-mantle` endpoint with two settings: `base_url` becomes `https://bedrock-mantle.{region}.api.aws/anthropic`, and the token goes in `api_key`. Model IDs need the `anthropic.` prefix, as with Claude Sonnet 5 below.

```python
import os
from anthropic import Anthropic

client = Anthropic(
    base_url="https://bedrock-mantle.us-east-1.api.aws/anthropic",
    api_key=os.environ["AWS_BEARER_TOKEN_BEDROCK"],
)

message = client.messages.create(
    model="anthropic.claude-sonnet-5",
    max_tokens=1024,
    messages=[{"role": "user", "content": "Hello, Claude"}],
)
```

This route works with bearer tokens only. It does not do AWS SigV4 request signing, which in Python requires `AnthropicBedrockMantle`.